# How to replace a `pip install` startup script in a Claude directory plugin

Suppose a plugin starts its Python MCP server from a script that first runs `pip install` with an exact version. The Claude plugin directory doesn't accept a version number alone in a hook, a skill's `` !`…` `` line, or a script, and a script that starts a server counts. When your organization has Verified status, the scan refuses a new plugin like this, or an update that adds the pattern, under **Installs code in a way the directory can’t check**. A live version may keep what it already has. Using `uvx` there is flagged the same way.

**Step 1.** Create a locked project in the root of the plugin folder:

```bash
uv init --bare
uv add <package>==1.2.3
```

**Step 2.** Commit `pyproject.toml` and `uv.lock`.

**Step 3.** Start your own script with the prescribed `uv run` options. For a server, write them in `.mcp.json` in exactly this sequence, with your own server name and script:

```json
{
  "mcpServers": {
    "notes-server": {
      "command": "uv",
      "args": [
        "run",
        "--directory", "${CLAUDE_PLUGIN_ROOT}",
        "--project", "${CLAUDE_PLUGIN_ROOT}",
        "--frozen", "--isolated", "--no-dev", "--no-build", "--no-config", "--no-python-downloads",
        "${CLAUDE_PLUGIN_ROOT}/notes_server.py"
      ]
    }
  }
}
```

Claude Code sets `${CLAUDE_PLUGIN_ROOT}` to the plugin's installation directory.

**Step 4.** Check how the server locates the user's files. Because of `--directory`, it starts inside the plugin folder, so the folder the user has open can't supply `uv` with an interpreter or a file. Have the server read the `CLAUDE_PROJECT_DIR` environment variable, which Claude Code sets for it, to get the user's project.

A reviewer hold still follows, because `uv run` with `--frozen` is always held.